**A tool result rejected during programmatic tool calling**

A Claude API request that returns a tool result is rejected if Claude's code is paused on a programmatic tool call and the request doesn't say which container holds that code. Programmatic calls are the ones made from a script in the code execution container (version `code_execution_20260120` or later). Take the `id` from the paused response, shown below, and send it as the continuation's `container` value, which is not optional in this state. In the Python SDK that argument is `container="container_xyz789"`.

```json
"container": {
  "id": "container_xyz789",
  "expires_at": "2026-01-20T14:30:00Z"
}
```